**What fields did SEP-1686 imagine for linking parent and child tasks?**

SEP-1686, the Model Context Protocol (MCP) tasks proposal created 2025-10-20, sketched two optional additions to the task status response for possible future nested tasks. `parentTaskId` identifies a subtask's parent, and `childTasks` lists the required subtasks, each with a pre-generated `taskId`, a `toolName` and optional `arguments`. In non-normative TypeScript:

```typescript
{
  taskId: string;
  status: TaskStatus;
  keepAlive: number | null;
  pollFrequency?: number;
  error?: string;

  // Extensions for nested tasks
  parentTaskId?: string;
  childTasks?: Array<{
    taskId: string;
    toolName: string;
    arguments?: object;
  }>;
}
```

The proposal said that the existing task metadata and status lifecycle were designed to be forward-compatible with these extensions. It is a historical record of the experimental `2025-11-25` feature, and the current specification is authoritative.